**Q: Okay, so my endpoint is getting Zoom meeting events now. What am I supposed to do with each one? I'd like to follow whatever the Zoom plugin's use-case guide suggests.**

The partner-built Zoom plugin in `anthropics/knowledge-work-plugins` pairs each webhook event with an action in its "Meeting Details with Event Subscription" guide:

| Zoom event | Action |
|---|---|
| `meeting.started` | Update status and notify users |
| `meeting.participant_joined` | Track attendance |
| `meeting.participant_left` | Log the departure time |
| `meeting.ended` | Finalize records and trigger post-processing |

This handling is the last step of the guide's runtime phase. It comes after the app has called `GET /meetings/{meetingId}` and stored the meeting's topic, host, settings and `join_url`.